**Q: Since we run Claude Code sessions through a self-hosted Agent Proxy, should I add Anthropic's hosts to `allowed_hosts` in the secrets file?**

No, keep them out. The `allowed_hosts` list on a secrets file entry decides where that entry's secret may go. With one of Anthropic's hosts on the list, the secret can reach Anthropic, and so can a Google Cloud ID token that the proxy creates.

Secret references exist to keep a credential's value on the proxy's side, with only `secret:<id>` saved in claude.ai. List just the hosts that the secret is meant for, such as `api.example.com` for a token that belongs to that API.